**The gap in `--release-idle-session-min`**

The `--release-idle-session-min` flag tells a Claude Code self-hosted runner to release a session that stays idle for the given number of minutes. It doesn't reach sessions that don't count as idle, for example one whose turn waits on an MCP server's `elicitation/create` request. Such a session keeps its runner slot past the limit. Operators who set this flag should therefore set `--kill-session-after-min` too. Self-hosted environments are currently a public beta on Team and Enterprise plans.